# How to join a meeting without login using the Zoom Meeting SDK for Windows

The zoom-meeting-sdk-windows skill, part of the partner-built Zoom plugin in the anthropics/knowledge-work-plugins repository, shows how a C++ application joins a Zoom meeting once the SDK has been initialized and authenticated.

1. Include `<meeting_service_interface.h>`.
2. Call `CreateMeetingService(&meetingService)` to obtain an `IMeetingService*`, and stop if the pointer is null.
3. Register a listener with `SetEvent` before joining.
4. Fill a `JoinParam`. Setting `userType` to `SDK_UT_WITHOUT_LOGIN` selects a join without login, and the details go into the `JoinParam4WithoutLogin` structure held at `joinParam.param.withoutloginuserJoin`.
5. Call `Join` and compare the returned `SDKError` with `SDKERR_SUCCESS`.

```cpp
bool JoinMeeting(UINT64 meetingNumber, const std::wstring& password) {
    CreateMeetingService(&meetingService);
    if (!meetingService) return false;

    meetingService->SetEvent(
        new MeetingServiceEventListener(&OnMeetingJoined, &OnMeetingEnds, &OnInMeeting)
    );

    JoinParam joinParam;
    joinParam.userType = SDK_UT_WITHOUT_LOGIN;

    JoinParam4WithoutLogin& params = joinParam.param.withoutloginuserJoin;
    params.meetingNumber = meetingNumber;
    params.userName = L"Bot User";
    params.psw = password.c_str();
    params.isVideoOff = false;
    params.isAudioOff = false;

    SDKError err = meetingService->Join(joinParam);
    return err == SDKERR_SUCCESS;
}
```

The meeting number arrives as a `UINT64`, the user name is a wide string, and `psw` takes the password's `c_str()`.

`MeetingServiceEventListener` is the skill's own class, derived from `IMeetingServiceEvent` and built from three function pointers. Progress is reported through its `onMeetingStatusChanged(MeetingStatus status, int iResult)` method. On `MEETING_STATUS_CONNECTING` it calls `OnMeetingJoined`, which prints "Joining meeting...". On `MEETING_STATUS_INMEETING` it calls `OnInMeeting`, the spot the skill marks for starting raw data capture. On `MEETING_STATUS_ENDED` it calls `OnMeetingEnds`, which reports that the meeting is over.